**How to prepare the network before starting Claude Code self-hosted runners**

Self-hosted environments are in public beta on Team and Enterprise plans. A runner is the process you deploy in your network to execute Claude Code cloud sessions, and both it and the session children it spawns connect outward.

1. **Install Claude Code from a host with suitable egress.** The one-line installer fetches `install.sh` from `claude.ai`. Installing or updating Claude Code on the host with the native installer also needs `downloads.claude.ai` on port 443.
2. **Run sign-in flows host-side as well.** Interactive `claude auth login` also reaches `claude.ai`, and the guided setup, `doctor`'s signed-in mode, and CI dispatch rely on it. Use a host whose egress permits it instead of widening what session containers can reach.
3. **Restrict session-container egress.** Allow the hosts in the network requirements and the specific internal services that sessions need. If you run a self-hosted Agent Proxy, narrow the list to the runner egress rule.
4. **Decide on plugin hosts for runtime.** Sessions need `downloads.claude.ai` only if they install plugins from the official Anthropic marketplace. The install counts and metadata shown in `/plugin` come from `storage.googleapis.com` on port 443.
5. **Update the IP allowlist, if your organization has IP allowlisting enabled.** Do this before the first start. Enter the public egress addresses of runners and session containers. Include the orchestrator host's address when you use on-demand runners, which an orchestrator launches, and the proxy's outbound address when you use a self-hosted Agent Proxy.

Step 5 does not replace step 3. Don't count on the allowlist to control runner or session traffic; apply default-deny egress at your own network boundary for that.